One message to create an app, then ordinary chat to refine it: this is the no-code workflow offered by an AI app builder in the Claude marketplace. Its listing says the custom software made on demand this way can be for a person or for that person's AI agent. The builder is Caffeine, which Claude reaches through the Caffeine connector.